Where do you want to examine an agent's activity, in the Claude Console or in your observability platform? For Claude Managed Agents (beta), each has its own tool. A Developer or Admin can inspect a session without writing code in the Console's session viewer, which other roles can't access. Getting turns, model requests, and tool uses into an observability platform takes OpenTelemetry tracing.